`mcp_authentication_failed_error` is how the next run of the Sentry triage Managed Agents quickstart fails once its Sentry MCP vault credential can no longer be refreshed. The refresh exchange stops succeeding when the grant was revoked in Sentry, when the upstream Sentry session behind it lapsed, or when the refresh token was rejected. Re-authentication is then needed, and `vault_credential.refresh_failed` is emitted to any webhook that has been registered.